**What workload is Anthropic's Claude content moderation cost estimate actually assuming?**

It models a social media platform moderating text, with these inputs:

- Volume: 1 billion posts per month, 100 characters each, for 100B characters in total.
- Input: 28.6B tokens, from a ratio of 1 token per 3.5 characters.
- Flag rate: 3% of messages.
- Output: 50 tokens for each flagged message, which adds up to 1.5B output tokens.

Those two totals, 28,600 MTok (million tokens) of input and 1,500 MTok of output, are then multiplied by each model's prices. The estimate rests on Anthropic's batch processing prompt for moderation, and actual costs might differ. If your posts are longer or you flag a different share of them, substitute your own numbers.